An editor at a trade newsletter finds Claude's drafts generic and suspects that it can do better. Anthropic's authors made a general argument along these lines on November 12, 2025 in "Improving frontend design through Skills": models often have the ability to do more than they express by default. Their example was design. Claude has strong design understanding, they wrote, but distributional convergence, the pull toward the safe choices that dominate training data, obscures it without guidance. They added that any domain where Claude produces generic outputs despite more expansive understanding is a candidate for a Skill, a document of instructions that Claude loads on demand. Their method has four steps: identify convergent defaults, provide concrete alternatives, structure guidance at the right altitude (neither hardcoded detail nor vague direction), and make it reusable through Skills. The editor could begin by listing the defaults she keeps seeing.